Bedtime stories from a Claude-powered children's storytelling app occasionally end before the dragon gets home. The developer has been deleting those test cases by hand so the grader doesn't fail them for lacking an ending.

The `/claude-api build-eval` layout handles clipped output without manual cleanup. Each row in `results.jsonl`, one JSON object per case, stores `prompt_id`, the full `prompt` text, `tags` and `grade`, together with both `stop_reason` and `status`. `status` has two values. It is `ok` normally, and `truncated` when the response hit `max_tokens`.

The runner should keep the unfinished story's row and set `"status": "truncated"`. The report then counts truncated rows, so the developer sees how often the limit was reached, and leaves them out of the means, so a story that ran out of room isn't scored as a wrong answer.